**What does a normal trace of an agent listing look like? I want a baseline.**

*Mine seems off and I have nothing to compare it with.*

For `ant --debug beta:agents list`, the documented example from the `ant` CLI opens with five lines in this sequence:

```text
GET /v1/agents HTTP/1.1
Host: api.anthropic.com
Anthropic-Beta: managed-agents-2026-04-01
Anthropic-Version: 2026-10-21
Authorization: Bearer <REDACTED>
```

Reading from the top, you have the request line with method and path, the Claude API host, the beta header that the CLI adds because agents are in beta, the API version header, and the credential with the key redacted. The example is cut off after the fifth line. A real run continues, since `--debug` prints the complete request and response, headers and body, to stderr.